**Detail-minded asker:** For a Docker Compose rollback of self-hosted Claude Managed Agents, is it enough to put only our additional Compose file in `COMPOSE_FILE`? The base and override files are standard.

**Answer:** List them all. When the stack uses extra Compose files, `COMPOSE_FILE` must name every file, including `docker-compose.yml` and any `docker-compose.override.yml`. A stack with an egress file, for example, uses:

```bash
export COMPOSE_FILE=docker-compose.yml:docker-compose.egress.yml
```

Add your override file to that list if you have one. Should your stack have a custom project name, export it as `COMPOSE_PROJECT_NAME`. Do both in the terminal where you run Compose commands, before you stop the new stack.